# Choosing a leak response for a research preview MCP tunnel in claude.ai

When a credential for a research preview MCP tunnel leaks, the first decision is which procedure applies. An Owner opens the tunnel's page from **Organization settings > Tunnels** in claude.ai and looks at the banner or the token shown there. The **Beta** badge does not decide the procedure.

| What the tunnel's page shows | Steps to follow |
|---|---|
| The banner "This is a beta tunnel" | The steps for that banner |
| "Use connect tokens for this tunnel" or a **Beta token** | The steps for a **Beta token** |
| A **Tunnel token** whose value you can show | The steps for "This is a beta tunnel" |
| A **Tunnel token** that you can only rotate | The steps for a **Beta token** |

The last two rows apply to an organization without access to MCP tunnels. Its page has a **Tunnel token** where a banner or **Beta token** would otherwise be.

The steps for "This is a beta tunnel" end with the tunnel archived permanently and a message to your Anthropic account team. If the page had no banner, include a request for access to MCP tunnels in that message, since setting up a new tunnel requires it.

One more choice completes that path. Take the first case that fits, if any does:

1. A private key, cluster, or host could be exposed. Follow the procedure for a compromised MCP tunnel, which also covers an Owner's account that could be exposed.
2. An Owner's account could be exposed. Secure the account and check each tunnel.